Aisha has run virtual machines on her Ubuntu desktop for years without joining any special group, because her desktop environment gives the logged-in user access to `/dev/kvm`. Setting up the Claude desktop app for long-running tasks, she is tempted to skip the group step.

She shouldn't. Cowork, the part of the Claude desktop app for longer agentic work, runs tasks in a QEMU and KVM virtual machine on Linux, where the app is in beta. Besides `/dev/kvm`, Cowork needs a second device, `/dev/vhost-vsock`, and only members of the `kvm` group can open it. Working access to `/dev/kvm` therefore isn't enough.

Aisha adds her user to the group:

```bash
sudo usermod -aG kvm $USER
```

She then logs out and back in. The same two steps apply to users who had no `/dev/kvm` access to begin with.